The founder of a small project-tracking startup has drafted a homepage that opens with "The best way to manage your projects" and closes with "You'll love it". A friend warns him that bragging like this could get him in trouble, and he wants to know what kind of statement it is.

In the taxonomy used by the marketing-claims-review skill, found in the product-legal plugin of Anthropic's claude-for-legal repository, both lines are vague or subjective claims: subjective assertions with no measurable content. "Revolutionary" is the third example the skill lists in this group. These phrases contain nothing that can be measured, which separates them from a specific factual claim such as a speed figure. The skill stops short of declaring them safe, however. It says that whether such claims are actionable depends on jurisdiction, context and audience, and that this should be researched before concluding.